In the Claude API, preserved thinking means earlier `thinking` blocks are replayed and stay valid while the conversation before them is unchanged. Safety and privacy rank above it. A secret, or personal data that must be deleted, comes out of `system`, out of `tools`, and out of every message and summary that holds it. Next, the `thinking` and `redacted_thinking` blocks after its first appearance are deleted, and all of them if it was in `system` or `tools`. This removal is intentional, so an audit of history edits should not treat it as a defect to revert.